**Script for an onboarding call: narrating a Linked billing approval**

Customer success staff can talk a customer through approval with this script. Linked billing, in beta as part of Claude Platform OAuth, connects the app to the customer's Claude organization so that the organization pays for the usage.

*Opening.* "You're leaving our product for Anthropic's approval page. Approving us, capping our spend, and unlinking us all happen on Anthropic's pages. You'll see our app's name and a **Cancel** button on every screen."

*Select an organization, if it appears.* "Pick the Claude organization that you want to link."

*How it works.* "This screen explains that your organization pays for this usage at its own rates. Click **Continue** when you've read it."

*Set a monthly spend limit.* "The amount box is blank to begin with. This is the spend cap for our app. Enter whole US dollars, so 150 and not 149.99. The alternative is **Continue without a limit**, which asks you to confirm. It saves no new cap, so an earlier cap for our app or your default cap still applies." Until the app is live, other cap rules for testing apply.

*Last screen.* "Review what our app can do, including the cap, then click **Link and authorize**."

*Return.* "Your browser is now back in our app. There's no confirmation screen after that click, so nothing was skipped."

*Afterward.* "To change the cap or unlink us later, open your Linked platforms page at https://platform.claude.com/keys/linked-platforms. You won't find those controls in our product."